The Claude Code VS Code extension changed its certificate handling in version 2.1.307. Its own requests now filter their trusted certificates the way the Claude Code CLI does, and voice dictation follows the same filtering. The extension's own requests also trust the file named by `NODE_EXTRA_CA_CERTS`, whether that variable is set in the environment or in user settings.